**Rescuing a rate-limited Claude API request in Ruby**

To rescue an HTTP 429 with the Anthropic Ruby SDK, code needs the class's full path through the dedicated errors namespace. The short form `Anthropic::RateLimitError` is wrong.

```ruby
rescue Anthropic::Errors::RateLimitError
```

Other failures take the same `Anthropic::Errors::` prefix. Statuses of 500 or higher use `InternalServerError`, and network problems use `APIConnectionError`. A 422 uses `UnprocessableEntityError`, a 404 `NotFoundError`, a 403 `PermissionDeniedError`, a 401 `AuthenticationError` and a 400 `BadRequestError`. For general handling, the two base classes are `APIError` and `APIStatusError`.